Every automated check passed, yet the quarterly report the agent produced for Kofi's marketing team answered a question nobody had asked. He had planned to ship his packaged instructions on the strength of that perfect score.

Evaluating an Agent Skill includes a human review step for this reason. Assertions are verifiable pass/fail statements about an output, and assertion grading and pattern analysis catch a lot, but they only check what Kofi thought to write assertions for. A human reviewer brings a fresh perspective. That person catches issues nobody anticipated, notices when an output is technically correct but misses the point, and spots problems that are hard to express as pass/fail checks. For each test case, Kofi or a teammate should review the actual outputs alongside the grades.